**Review comments on a cost memo for risk detection**

An engineer drafted a short memo on the cost of risk detection, the feature of self-hosted Claude Managed Agents whose checks review agent sessions. A colleague reviewed it line by line.

*Draft: "We need to find out who will send us the bill for the reviews."*
Comment: We already know. The reviews call Claude Haiku 5.5 through the inference provider that our server uses, and that provider charges us for the calls. Name the provider in the memo. If we want the model's rates on the Claude API, the Model pricing page lists them.

*Draft: "Spend has no ceiling, so a busy day could cost any amount."*
Comment: This is wrong. Checks stop when they reach a daily spend limit of $2,000 USD. Add that the limit is measured at list prices, because a reader needs to know which prices the number refers to.

*Draft: "The Risk detection page shows what we have spent this month."*
Comment: The **Risk detection** page shows administrators the cost of one check, the most recent one that completed. Describe it that way, and do not present it as a monthly total.

*Draft: "Take the first check's cost and multiply by 30 for a monthly estimate."*
Comment: The first check reviews sessions from the last 28 days, which is a much longer span than one day of activity. Multiplying it by 30 treats four weeks of history as a typical day. Base the estimate on the cost of a later daily check.